The onboarding script at a crop-planning platform generates a sign-up link for every farm cooperative the moment its record is created. One cooperative replies that it already connected this record for its staff's own use, and another says it won't be ready for a month.

For customers who apply to Anthropic for Enterprise Frontier Safeguards (EFS), Claude Platform separates two actions that follow creation of the user profile. The platform first sends the customer "Apply from a vendor's link". It then creates an enrollment link for the user profile when the customer is ready, so the second cooperative's link can wait. The first cooperative needs no enrollment link, because the step is skipped when a customer says they already linked the user profile for their internal use. Both are served as customers without EFS for now.